**Q: Connector tool versus connector scope permissions on an Anthropic role: what actions does each have?**

They use different vocabularies. In the `anthropic_rbac_role_permissions` data source of the Anthropic Terraform provider (public beta), each item pairs a `resource` with an `action`, and the kind of resource decides which actions can appear.

A `connector_tool` grant applies to a tool of a connector and carries a tool-access action, either `use` or `always_allow`. A `connector_scope` grant names an OAuth scope and carries the scope action `grant`. That action means the role may receive the named OAuth scope when tokens are minted for the connector.